**Does locking hooks make skills that declare hooks unavailable?**

*Several of our project skills have hooks in their frontmatter. I figured a hooks lock in Claude Code would remove those skills entirely.*

It doesn't remove them. With `"hooks"` in the `strictPluginOnlyCustomization` array in Claude Code managed settings, the frontmatter hooks stop running, but the skill, custom command or agent that declares them still loads. That holds as long as its own surface isn't locked: adding `"skills"` to the array stops personal and project skills and custom commands from loading, and adding `"agents"` does the same for agents.

One side effect remains. A personal or project skill that declares `hooks` loses its `allowed-tools` pre-approval, unless it runs in a subagent through `context: fork`.